Sometimes you can't rule out that an API key reaches a process that should call Claude with one customer's OAuth access token. Linked billing, in beta as part of Claude Platform OAuth, has a safeguard for that process. With it in place, a request that leaves with `ANTHROPIC_API_KEY` either fails or is charged to the customer that its header identifies. To get this, add three things to each request: `billing_policy` with `bill_to: "user_profile"`, the `anthropic-user-profile-id` header, and the beta header `user-profiles-billing-2026-10-01`.